**`parentSettingsBehavior` in an Auto mode `managed-settings.json`**

`parentSettingsBehavior` belongs in a Claude Code `managed-settings.json` that sets Auto mode classifier rules for Claude Desktop on 3P. Without it, Claude Code ignores the managed policy values that Claude Desktop supplies to tasks and Code sessions, except in a Code session that gets `code` settings from a Claude apps gateway. For a device with no other Claude Code managed settings:

```json
{
  "parentSettingsBehavior": "merge",
  "autoMode": {
    "environment": [
      "$defaults",
      "Key internal services: the ticket tracker at tickets.example.corp"
    ]
  }
}
```